Someone who wants to build and manage a WordPress site by chatting with Claude can find a plugin for that purpose in the Claude marketplace. The listing describes the work as happening "through a conversation". The plugin is named WordPress, its tagline reads "Build & publish with WordPress", and its page is claude.com/marketplace/plugins/wordpress-com, where an "Add to Claude" link appears.